**Q: What is Adspirer Social Ads? I saw the name while looking at add-ons for Claude.**

Adspirer Social Ads is a listing in the Claude marketplace, found at claude.com/marketplace/plugins/adspirer-social-ads-connector, and it can be added to Claude from that page. It is a paid social advertising agent, meaning an agent that handles advertising bought on social media platforms. It covers two ad platforms: Meta Ads, which means Facebook and Instagram, and TikTok Ads. The listing describes Adspirer Social Ads as an AI performance marketer that works like a member of the user's team, researching competitor ads and then planning, launching and running social advertising campaigns.